Aiko teaches primary school maths and has built a homework helper with Claude on Google Cloud's Vertex AI, giving it a calculator function. It worked until a pupil typed "What's 10 + 10 and what's 30 + 30?" Her code ran the first sum only, because she had written it to expect one function request per reply.

With tool use, Claude can request multiple tool calls in a single response. Each request is a tool use block, a piece of the response that asks the developer's code to run a function with certain inputs. For that two-part question Claude might send two separate calculator tool use blocks, one for 10 + 10 and one for 30 + 30. Aiko's code needs to handle every tool use block in the response, run the calculator for each, and send back each result with the unique ID of its block.